Some Claude Cowork plugins should be optional, some should be there from the start, and some should never be switched off. The person who publishes a plugin to an organization's private marketplace, its catalog of company-approved plugins, makes that decision at publishing time. An opt-in plugin is published as "Available to install." One that everybody starts with but can disable is "Installed by default." One that remains on is "Required."